**Getting stalled work moving again in an agent team**

When part of a parallel job goes quiet, the Claude Code instance handling it may have hit an error and halted. You can recover either by sending it more instructions yourself or by spawning a replacement to carry on. Look at what it printed first: switch to its pane if the team uses split panes, or highlight it in the agent panel and press Enter if it runs in-process. Such an instance is a teammate, a member of a Claude Code agent team, which is an experimental feature that is off by default.